**I know Claude's Google Calendar connector only reads my calendar when I ask for something. I assume Claude Meetings follows exactly the same rules?**

That assumption isn't safe. Claude Meetings, which is in beta, does use your Google Calendar connection, but it works differently from the privacy and data handling that describes the Google Workspace connectors (Gmail, Google Calendar, and Google Drive). Statements about those connectors, such as Claude accessing your data only when you explicitly ask a question or request an action that needs it, shouldn't be carried over to Claude Meetings. Read the Claude Help Center article "Use Claude Meetings" for how that feature handles your calendar.